Claude's language abilities differ by language. Its training in English is extensive, it performs well in many other common languages, and it has some ability to communicate in less common ones. Claude also has extensive knowledge of programming languages. Users can select a language in their Claude settings, following the Help Center article "How to use Claude in your preferred language."